Check 1 of the Video SDK Flutter preflight runbook, a checklist in the Zoom plugin for Claude (repository anthropics/knowledge-work-plugins), is titled "Confirm Integration Surface". It asks the developer to confirm that the app is a Video SDK custom session flow for Flutter and not a Meeting SDK integration. It also asks for verification that the app's UI and state are driven by session events rather than by meeting semantics.